**What goes in `tools` for a browser driver?**

*I have a driver object from my browser provider. Do I need to convert it into a tool definition before handing it to the tool runner?*

No conversion is needed. With the beta browser toolset in the Anthropic Python and TypeScript SDKs, the driver instance, meaning the object that operates the browser, is itself the entry in `tools`. In Python, with `client` as an `Anthropic()` client and `browser` as your driver instance:

```python
runner = client.beta.messages.tool_runner(
    model="claude-opus-5-6",
    max_tokens=1024,
    tools=[browser],
    messages=[
        {"role": "user", "content": "Open example.com and tell me its heading."}
    ],
)
```

TypeScript works the same way: write `tools: [browser]` in the object you pass to `client.beta.messages.toolRunner`. The tool runner then runs the agentic loop with that driver.